**Why one repo ignores your `/remote-env` choice**

An environment picked with `/remote-env` in Claude Code carries across all projects on the machine, because the choice is stored in user settings and stays until changed. One repository can still use a different cloud environment if a settings layer with higher precedence, for instance its project settings, sets the same key. For a self-hosted environment, recognizable by an ID of the form `ccpool_...`, the rule on acceptable settings layers is stricter. The key involved in each case is `remote.defaultEnvironmentId`.